**Postmortem: the generator that sent an empty domain list**

*Summary.* A deploy script that updates our Claude Managed Agents news agent (beta header `managed-agents-2026-04-01`) failed twice with a 400 `invalid_request_error`. Both failures came from the Python helper that builds the `web_search` entry of the agent toolset.

*First failure.* A customer had no preferred sites, so the helper produced `"allowed_domains": []`. The response included `allowed_domains: Empty list of domains is ambiguous. Provide at least one domain or null.` To put no per-tool restriction on the tool, the field is left out or set to `null`.

*Second failure.* Another customer had both favorite and unwanted sites, and the helper wrote `allowed_domains` (the only hosts the tool can reach) next to `blocked_domains` (hosts it can never reach). The API answered with `Only one of allowed_domains or blocked_domains may be set.`

*Fix.*

```python
def search_entry(allowed, blocked):
    entry = {"name": "web_search"}
    if allowed and blocked:
        raise ValueError("choose one list")
    if allowed:
        entry["allowed_domains"] = allowed
    elif blocked:
        entry["blocked_domains"] = blocked
    return entry
```

*Follow-up work.* The helper still ignores three rules that bind both lists equally: at most 64 domains, 1 to 255 characters per domain, and no repeated domain inside a list.

*Exposure.* Agent updates are one of four requests that run this validation. Agent creation runs it too, and so do session creation and session update whenever they supply `tools`. Any of our scripts that passes the helper's output through those calls would have hit the same errors.